A community theater's ticketing tool reads emailed seat requests and needs each one as a record with show date, party size and section. The developer wants schema-shaped replies but has a personal rule against shipping on beta features, so he needs to know which Claude models qualify.

Structured outputs, which make Claude's responses conform to a schema, left beta on the Claude API on January 29, 2026 for three models: Claude Opus 4.5, Claude Sonnet 4.5 and Claude Haiku 4.5. That release brought expanded schema support, improved grammar compilation latency and a simplified integration path with no beta header. The format is set through `output_config.format`.

Claude Haiku 4.5 had joined a little earlier, gaining structured outputs support on December 4, 2025. The out-of-beta status applied to the Claude API; the feature stayed in beta on Amazon Bedrock and Microsoft Foundry.